**Outbound network requirements of the Claude Agent SDK**

`api.anthropic.com` is the host that a container running the Claude Agent SDK must be able to reach over outbound HTTPS. The destination changes when the SDK runs on Amazon Bedrock or on Google Cloud's Agent Platform: in those cases the container needs HTTPS access to that provider's regional endpoint instead. Model access may not be the whole list. If the agents use MCP (Model Context Protocol) servers or external tools, the endpoints of those servers and tools need outbound access too.